If a user is removed from a Slack channel after subscribing to its events over MCP (Model Context Protocol), the server's periodic permission re-check catches it and the subscription ends with a `terminated` signal. Had the user lacked access from the start, the subscribe request would have failed with `Forbidden`. Even while events flow, having received one is not authority to act, so the agent's follow-up tool calls still need ordinary MCP authorization. These are the authorization defences of SEP-3415, the Events extension created on 2026-10-05.